**Does a Claude citation range starting at 1 mean the first item or the second?**

The answer depends on the document type. A range from 1 to 2 on a PDF points to the first page alone, while the same range on a custom content document points to the second block of the `content` list supplied in that document. In both cases the end value marks the first item left out. The difference comes from the Claude API's indexing rules for citations: page numbers are 1-indexed, unlike every other location, and content block indices are 0-indexed.